Isolating and hardening an agent's sandbox becomes your responsibility as soon as its tools execute on your own infrastructure. Claude Managed Agents, a beta feature, calls that arrangement a self-hosted sandbox. A team that wants Anthropic to handle sandbox security picks the other option, a cloud environment. The location of tool execution is what decides which party carries the work.